# Design note: automating per-user write access for the remote Microsoft 365 connector

**Goal.** Only some people who use the Anthropic-hosted Microsoft 365 connector in Claude Desktop on 3P should have write actions.

**Options considered.** Accepting the admin consent link enables writes for every remote connector user. Revoking the write scopes enables them for nobody. Both are enforced in Microsoft Entra. Blocking write tools through `toolPolicy` in Claude Desktop managed configuration chooses by device. Our rule is about people, so we use the remaining Entra control: revoke the write scopes tenant-wide and grant them user by user.

**Starting state.** On the connector app, **M365 MCP Server for Claude**, read scopes stay approved for the tenant and no write scope does. The work requires at least the Cloud Application Administrator role.

**Why a script.** Entra's single-user grants cannot target a group; each belongs to one user. Changes in who has write actions therefore need automation.

**Script behavior**

- *User gains access:* follow Microsoft's "Grant consent on behalf of a single user" procedure. The client application is `07c030f6-5743-41b7-ba00-0a6e85f37c17`, the resource is Microsoft Graph, and the permissions are the write scopes that person needs.
- *User already has a grant for the app:* update it. Microsoft's script makes a new grant on the assumption that none exists.
- *User loses access:* delete the grant using Microsoft Graph or PowerShell.

**Auditing.** The **User consent** tab on the app's **Permissions** page shows what individual users have been granted. It serves for review, but the Entra admin center has no way to revoke these grants, so removal of write scopes goes through Microsoft Graph or PowerShell.